The wording of a policy error in Claude Code tells an administrator which MCP list to inspect. If `claude mcp add` returned `Cannot add MCP server "<name>": not allowed by enterprise policy`, the server has no match on the allowlist, `allowedMcpServers`. If it returned `Cannot add MCP server "<name>": server is explicitly blocked by enterprise policy`, the server matched a denylist entry in `deniedMcpServers`, and such a server stays blocked even when the allowlist also covers it.